To pull the final answer out of his agent's event stream, a student building a study assistant wrote a loop that inspects every event's type and guesses which one holds the reply. The Claude Agent SDK for Python makes that search unnecessary. `ClaudeSDKClient.receive_response()` yields events in order (system metadata, assistant text or tool calls, tool results) and guarantees that the last one is a `ResultMessage`. He can collect everything into a list and read the last item:

```python
from claude_agent_sdk import ClaudeSDKClient

async def ask(options, msg):
    async with ClaudeSDKClient(options=options) as client:
        await client.query(msg)
        messages = [m async for m in client.receive_response()]
    return messages[-1].result, messages[-1].session_id
```

`options` is a `ClaudeAgentOptions` object. `messages[-1].result` holds the final answer, and `messages[-1].session_id` holds the session ID, which he can store to resume the conversation in a later run.